Claude Security, Anthropic's vulnerability scanning product, uses Claude Mythos 5 to scan code that the customer owns. It returns detailed findings rather than raw outputs, and it does not expose the model itself. According to Anthropic's August 21, 2026 announcement, this means defenders can access the capabilities of Mythos 5 without the model becoming accessible to those who might misuse it.